Gareth's Model Context Protocol (MCP) server is already processing a client request to look up someone's repositories when it finds that it lacks their GitHub username. He needs a way to ask at that point in the work.

Elicitation covers this. In the 2026-07-28 MCP specification, a server MAY request information from a user during the processing of a client request by sending an `InputRequiredResult` that contains an `elicitation/create` request. The client must support the mode used. Gareth places this inside `InputRequiredResult.inputRequests`:

```json
{
  "method": "elicitation/create",
  "params": {
    "mode": "form",
    "message": "Please provide your GitHub username",
    "requestedSchema": {
      "type": "object",
      "properties": {
        "name": {
          "type": "string"
        }
      },
      "required": ["name"]
    }
  }
}
```

If the user accepts, the client returns the answer inside `inputResponses` on the retried request, for example `{"action": "accept", "content": {"name": "octocat"}}`.